**Isn't Anthropic's "Building effective AI agents" guide only about multi-agent systems? I just need one agent for a narrow job.**

It covers more than that, and your case is included. Anthropic describes the guide as examining "the full spectrum of AI agent implementations", from single-agent systems that handle focused tasks to sophisticated multi-agent architectures that tackle complex, multi-domain challenges. Alongside that range, "Building effective AI agents" presents real-world use cases across industries, explores architectural patterns and their trade-offs, and sets out frameworks for making informed implementation decisions. One agent doing a narrow job fits the single-agent end of what the guide discusses.